`--allowedTools` is a Claude Code flag that adds allow rules for one session. It is the per-session override for `permissions.allow`, the settings array of tool uses approved without asking. The flag doesn't defeat deny rules. If any settings file, whether user, project, local or managed, contains a deny rule, the tool that the rule names remains blocked even when `--allowedTools` lists it.